A response such as `{"id": "12345678-1234-5678-1234-567812345678", "type": "organization", "name": "Organization Name"}` identifies the organization behind a Claude Admin API credential. An onboarding script might print these values at startup so that its operator can see the target organization before any changes are made. In Python, the lookup is one call:

```python
import anthropic

organization = anthropic.Anthropic().organization.retrieve()
print(organization.id, organization.name)
```

The endpoint behind this method is `/v1/organizations/me`.